Stating your problem or question specifically helps Claude put its effort and thinking time to good use, whichever settings are active. Beyond the prompt, the task decides the effort level. When work is extremely difficult and correctness is critical, accept longer response times and select Max. When the job is complex coding or an agentic task and the model is Claude Opus 4.7 or newer, begin with Extra high (xhigh).